**Code review: a Bundle attachment report for Claude Tag**

This Python change uses the Claude Tag API, a beta for Claude Enterprise organizations. Its stated goal is to report everywhere a Claude Tag Bundle (a named set of access such as connectors and repositories) is attached in Slack.

```python
client = anthropic.Anthropic()

targets = client.beta.organization.claude_tag.bundles.targets.list(
    "capp_011CZkZjLP1cWxj5EtMmdgbq"
)

print("All attachments of this Bundle:")
for target in targets:
    print(f"{target.id}: {target.type}")
```

**Comment 1: the heading overstates the output.** The call is correct, and the loop fetches further pages automatically. However, targets cover only attachments to Slack channels and Slack workspaces. Please retitle the output "Channel and workspace attachments", and add a line telling the reader to check claude.ai for the rest.

**Comment 2: name the attachments this misses.** If someone attached the Bundle to our Slack defaults, the organization-wide values set in claude.ai, this list won't show it. The same holds when the Bundle is attached through a rule covering many channels, which attaches it to channels by name. An empty result doesn't mean the Bundle is unattached. The runbook should list both as manual checks in claude.ai.

**Comment 3: the planned loop over List Bundles.** The follow-up intends to run this for every Bundle that List Bundles returns. That set excludes Bundles managed by Claude Tag itself, such as one it creates for a channel, so the report should say that those are out of its scope.

**Comment 4: shared channels.** When a channel is shared with another workspace, the set of Bundles that apply there changes. Mark shared channels in the report so that reviewers examine them separately.